**I maintain a Claude Code plugin whose entry has a `headersHelper`. In which situations will it actually get downloaded onto a user's machine?**

Only when the user installs or updates that one plugin by itself. On any operation other than a single-plugin install or update, Claude Code neither runs the entry's `headersHelper` (the command that prints HTTP headers for the download) nor fetches its archive. A user who already has the plugin stays at the installed version, and one who doesn't have it stays without it.

The operations that hit this rule include installing several plugins at once, installing from a plugin suggestion, being pulled in as another plugin's dependency, background auto-update, and session start for a plugin whose archive was never downloaded.